**Q: Just checking: when Claude for Manufacturing updates our Quality Register, only I can see it until I pass it on, correct?**

Yes, that is what the `ncr-writeup` skill has Claude report. After updating the Quality Register, the site's list of nonconformance reports, Claude gives its URL in a line like this example for a site called Fairview: "Updated **Fairview: Quality Register**, `<url>`. Private to you until you share it."

A sensitivity line follows: "Internal: it lists customer names and notification deadlines. Check who you share it with." The skill also restricts the wording of that report. Claude is never to describe the register as "shared" or "posted."